**I've got several MCP event subscriptions running in the Inspector and the log is a jumble. How do I monitor just one, or pause it?**

Each subscription has its own card in the Events tab of the MCP Inspector web client. Click **Filter Log** on a card to narrow the log to that subscription, and use **Stop**, **Resume** and **Remove** to control it. A card shows the mode, state, current cursor and tallies of events, gaps, errors, reconnects, duplicates and invalid payloads.

The **Occurrences** log runs newest first. Every payload is shown as inert JSON text with a payload-schema validation badge, interleaved with gap, error, reconnect and termination markers. The tab requires a modern-era connection to a server that declares the Events extension (`io.modelcontextprotocol/events`).